**Timeline of a comps build under the comps-analysis skill**

The comps-analysis skill in Anthropic's anthropics/financial-services repository gives Claude an order of work for a comparable company analysis ("comp"), a spreadsheet that benchmarks peer companies. The order follows the skill's philosophy, "Build the right structure first, then let the data tell the story." Claude is told to stop and verify with the user along the way, so that errors surface early, and not to deliver a sheet built end-to-end in one pass.

**Stage 1, structure.** Headers come first and are meant to force strategic thinking about what matters. Claude shows the user the header layout before any data goes in.

**Stage 2, raw inputs.** Clean data is entered next. When the S&P Kensho MCP, FactSet MCP or Daloopa MCP data connector is available, these are to be the exclusive source of financial and trading information, with no web search. Bloomberg Terminal, SEC EDGAR filings and other institutional sources are for use only when those MCPs are unavailable. Raw inputs such as revenue, EBITDA and share price are the only hardcoded values the skill allows, and each gets a cell comment stating its source. Claude then shows the input block and confirms sources and periods.

**Stage 3, operating metrics.** Transparent formulas are built on the inputs. The calculated margins are sanity-checked with the user before valuation begins.

**Stage 4, valuation multiples.** Claude presents the multiples and confirms that they look reasonable.

**Stage 5, statistics.** These are added last and should emerge automatically from the data and formulas already in place.

The skill's test for the finished file is that a person who didn't build it can read it immediately.